Ask your Anthropic account team before shortening how long Safety Case files and your team's responses are kept in an Enterprise Frontier Safeguards (beta) bucket on Amazon S3. The reason is that expiry goes ahead even for a file whose review is unfinished. Left alone, the period is 2,555 days (about 7 years), and 9,999 days is the ceiling. No other value in the setup file is yours to set except this one, `ReviewExpiryDays`, which Terraform spells `review_expiry_days`.